# Tracing six inputs through a TypeScript `navigate` check

In Claude's browser use tool (`browser_toolset_20260801`), the `navigate` member takes a `url`. The Claude API doesn't filter the URLs Claude opens and can't turn one down for you. More generally, the tool's input bounds and output conventions are stated to Claude without API enforcement, so your code validates inputs, from URLs to coordinates.

```typescript
function classify(raw: string) {
  if (["back", "forward", "reload"].includes(raw)) {
    return { kind: "history", action: raw };
  }
  let parsed: URL;
  try {
    parsed = new URL(raw);
  } catch {
    try {
      parsed = new URL(`https://${raw}`);
    } catch {
      return { kind: "refuse" };
    }
  }
  if (!["http:", "https:"].includes(parsed.protocol)) {
    return { kind: "refuse" };
  }
  return { kind: "load", url: parsed };
}
```

| `url` value | Outcome |
| --- | --- |
| `reload` | Handled as a history keyword |
| `example.com/pricing` | No scheme, so treated as `https://` |
| `http://example.com` | Passes the scheme check |
| `javascript:alert(1)` | Refused |
| `file:///etc/hosts` | Refused |
| `chrome://settings` | Refused |

Order matters here. The keywords `"back"`, `"forward"`, and `"reload"` come first, the `https://` default second, and the scheme test last. That test reads the scheme from a URL parser; a string-prefix comparison is the approach to avoid. A `refuse` outcome, which also covers `data:` and every other scheme besides `http` and `https`, should become an error result for that call.

A `load` outcome settles the scheme only. The handler still has to compare the host with your domain allowlist, and compare it again after redirects.